**Sending an end customer to the Verification Portal**

A platform that wants to send one of its registered end customers to the Verification Portal from Claude Platform on AWS does so with a link created for that customer's user profile. In the beta User Profiles API on platform.claude.com, the link comes from a `POST` to the `enrollment_url` path beneath the profile's ID, an operation called Create Enrollment URL:

```
POST /v1/user_profiles/{user_profile_id}/enrollment_url
```